**Making a RAG system with Claude more accurate**

Developers tuning a retrieval-augmented generation (RAG) system have two Claude Cookbook recipes to draw on. Summary indexing and reranking are the optimization techniques in the July 2024 recipe "Retrieval augmented generation". Another approach raises accuracy by adding context to each chunk ahead of the embedding step, with prompt caching as part of the method. Its name is contextual retrieval, and the September 2024 recipe for it is "Enhancing RAG with contextual retrieval".